A freelance illustrator, Jonas, treats the old design site as a permanent archive. Two years from now, he figures, he can pull up any past client layout he needs.

That plan won't hold. Standalone Claude Design (claude.ai/design) closes on December 14, 2026, because Claude Design now lives in Claude. His originals stay in the standalone version until that date, and the ones he has already moved are read-only there. Anything left behind is deleted some time after the close, per Anthropic's data retention practices.

Jonas should move or download whatever he wants to keep before December 14. Moving puts a project in Claude; downloading gives him its files. Chats and comments neither move nor come with downloads, so he saves the useful ones himself while the site is open.